`ensure_project_skills` is the function in `shopping_agent_sdk` (the shopping agent's Claude Agent SDK runtime in `anthropics/commerce-agents`) that links `../skills/*` into the package directory's gitignored `.claude/skills/`. The options then allow the `Skill` tool for those skill names. The static prompt from `shopping_agent.prompt` carries the same skill index and adds `SKILL_TOOL_ADAPTER`, defined in `commerce_common/agent_sdk.py`, which directs the model to `Skill` rather than `load_skill`.